The `display` key of the Claude API `thinking` parameter decides whether thinking text comes back in the response. On Fable 5/5.1/5.2, Mythos 5/5.1/5.2, Opus 4.7+ and Sonnet 5+ it defaults to omitted, which leaves the thinking text empty. Setting it to `"summarized"` opts in to readable thinking, as in this Python request:

```python
response = client.messages.create(
    model="claude-opus-5-6",
    max_tokens=16000,
    thinking={"type": "adaptive", "display": "summarized"},
    messages=[{"role": "user", "content": "What is 27 * 453?"}]
)
```